Samuel, a computational chemist on an Enterprise plan, looks for a place to store a service's key so that it's ready for later analyses. He also wants to adjust the steps Claude plans for a job. He finds neither option in his Cowork tasks in the Claude desktop app.

He is using Claude Science (beta), Claude's tools for scientific research, in an organization that keeps **Chat and Cowork unified** off. The two features he wants are saved API keys and editable plans. Both are included in Claude Science when **Chat and Cowork unified** is on, and neither is included when Claude Science is used in Cowork only.

Samuel would get them if an Owner moved the organization to **Chat and Cowork unified**, the recommended setup. Turning it on can affect the whole organization, so the Owner should first check who gets it.